**Five mistakes to avoid when nudging toward the advisor tool**

A nudge is a user message that reminds an executor model to consult its advisor model through the Claude Messages API's advisor tool (beta, header `advisor-tool-2026-03-01`). These errors arise in Python agent loops that send one.

**1. Forgetting earlier consults.** Checking only the latest response can send a reminder to an executor that already called. Carry a flag forward and nudge only while it is false:

```python
advisor_called = advisor_called or any(
    block.type == "server_tool_use" and block.name == "advisor"
    for block in response.content
)
```

**2. Packing the reminder in with tool results.** The API accepts consecutive user messages, so the nudge should follow the tool-results message on its own. Anthropic saw equivalent behavior from both shapes on Claude Haiku 4.5 and Sonnet executors, and the standalone message is plainly separate from tool output.

**3. Nudging against the system prompt.** If the prompt already says something like "reserve the advisor for genuine uncertainty", the two instructions clash. Leave the nudge out.

**4. Nudging trivial tasks.** More reminders mean more consults, including needless ones. For workloads mixing simple and complex tasks, move `NUDGE_TURN` (the assistant turn the reminder precedes) from 2 to 3 so two-turn tasks end before it fires, or gate it on a complexity signal you already have.

**5. Re-sending a truncated turn.** When `max_tokens` cuts off a response, leaving that assistant turn as the final message makes it a prefill, and Claude 4.6 and later models reject prefill. Take the turn out of `messages` and retry with a higher `max_tokens`. Keeping it and continuing with a new user message is allowed only when it contains no `tool_use` block.